Three hundred scanned museum catalogues, some thin and some enormous, feed a Claude-based exhibit-label writer. Its developer fears that attaching them to eval cases will turn the report into a file too heavy to open, and considers leaving them out.

She can attach them all. The full report of the `/claude-api hillclimb` workflow applies a size cutoff of about 2 MB when it builds `report.html`. Attachments under it are inlined into the report, and bigger ones remain download links so the report doesn't balloon. The declaration on the `results.jsonl` row looks the same in both cases:

```json
"attachments": [{"kind":"pdf","ref":"baseline/inputs/case_41.pdf"}]
```

A 700 KB catalogue is therefore embedded and opens in the browser's native viewer above the first user turn, while a 9 MB one appears as a link. Each `ref` stays relative to the flow root, the directory that holds `baseline/`.